Data and Management are the two CloudTrail event types under which Claude Platform on AWS logs its API routes. Among Claude Managed Agents resources, sessions, environments and memory stores fall under Data, and so do the environment work routes beneath `/v1/environments/{id}/work`. Vaults and webhooks fall under Management, and the vault credential routes beneath `/v1/vaults/{id}/credentials` follow their parent vault into that category.